A proposal from an ineligible organization gets turned down before anyone scores it, so the evenings spent writing it are lost. For this reason, starting to draft ahead of the decision to bid or not (the go/no-go) is ranked as the costliest mistake of all in the gotchas file of grant-rfp-writer, the grant and RFP writing skill in Anthropic's small-business plugin. The file points out that the loss often runs to several evenings and falls on someone short of them.